**Questions and Answers About Claude Security**

Claude Security is Anthropic's product for scanning code for vulnerabilities. In the app on Claude.ai, its scans run on Claude Mythos 5.1.

*What does it look for?*
It concentrates on high-severity vulnerabilities. These include authentication bypasses, injection flaws, memory corruption, and complex logic errors that pattern-matching tools typically miss. Anthropic says it does particularly well on context-dependent vulnerabilities, where code in multiple files has to be understood together.

*Why would pattern-matching tools miss such errors?*
According to Anthropic, traditional tools often match code against rules. That approach catches known vulnerability patterns, but it can miss complex issues and can produce high false positive rates. Anthropic says Claude Security can read Git history, trace data flows, and understand business logic, and so can find real vulnerabilities and generate real fixes.

*Can its patches be applied without checking?*
No. Each finding presents the vulnerability, the reason it matters, and a proposed fix meant to preserve the code's structure and style, and each patch requires human review and approval. Anthropic's warning is direct: "Claude can make mistakes, so you should always review proposed patches before applying them, especially for critical systems."

*Must a scan cover the whole repository, and must someone start it?*
Neither is required. A scan can be scoped to a specific directory, and scheduled scans give ongoing coverage without manual kickoffs.

*Is there a version for Claude Code?*
Yes. The Claude Security plugin is in beta for all Claude Code users. It scans, validates, and patches inside Claude Code, using the models in the user's Claude Code account, and keeps all code within the user's environment.